**Can I download a Skill version's content on Microsoft Foundry?**

*Skills work in our Messages API calls on a Hosted on Anthropic deployment, so I expected every Skills endpoint to be there. I want to fetch the content of a specific version.*

That particular endpoint is the exception. Microsoft Foundry does not support the skill version download endpoint:

```
GET /v1/skills/{skill_id}/versions/{version}/content
```

Your working Messages API calls are consistent with this. Agent Skills are available on Foundry through the Messages API for all models, on Hosted on Anthropic deployments only, and the version download is excluded from that support. Any Foundry tooling you write should not depend on this call to retrieve a version's content.